Six Claude Opus models are Active, which means fully supported and recommended for use. Their tentative retirement dates on Anthropic-operated platforms, such as the Claude API, are stated as "not sooner than":

| Model | Not sooner than |
| --- | --- |
| `claude-opus-5-6` | December 21, 2027 |
| `claude-opus-5-5` | September 22, 2027 |
| `claude-opus-5` | July 24, 2027 |
| `claude-opus-4-8` | May 28, 2027 |
| `claude-opus-4-7` | April 16, 2027 |
| `claude-opus-4-6` | February 5, 2027 |